To see which effort and speed a new agent received when you specified neither, read what came back from the create call in the Claude Managed Agents beta. An example for `claude-opus-5-6` shows `"effort": {"type": "medium"}` and `"speed": "standard"`, filled in as defaults. Alongside your echoed settings you also get an `id`, a `type` of `"agent"`, a `version`, and the timestamps `created_at`, `updated_at` and `archived_at`. All of it is in the agent creation response.